The option `"drop_block"` applies when a developer's own code has summarized or cut older turns of a Claude API conversation on a model with preserved thinking, such as Claude Opus 5.6. A turn that survives the cut still carries thinking, and that thinking now fails the prefix check, the test that the history before a thinking block is unchanged. Sending `"drop_block"` deals with it. The alternative is to strip the thinking out of the kept turn before the request goes out. Choosing `"drop_block"` depends on the `thinking.block_binding` setting and the `thinking-binding-controls-2026-08-01` beta header reaching the API.